"Did someone already set this up?" Dele, a new Admin of his company's Claude Console organization, opens the Security page and sees the company's email domain under Domains, although no one on his team remembers entering it.

This is expected. The organization owner's email domain appears on the Domains list automatically, so Dele doesn't need to click "Add domain" for it. That button is for additional domains, which an Admin adds, verifies, and toggles to Discoverable.

The list matters for organization discovery, the Console feature that lets people find and join an organization at sign-up with a business email address. To let people search for the owner's domain, Dele clicks the toggle under Discoverable for it. The feature is unavailable when single sign-on (SSO) is enabled.